**How to Produce a Figures Block in Claude for Manufacturing**

In the Claude for Manufacturing plugin (Anthropic's claude-plugins-official repository), `shared/computed-figures.md` requires every skill run that reports a number to emit a figures block, a code-produced table with one row per figure. The steps below follow that file's requirements.

1. **Generate the block with code and put it first.** It comes before the prose that uses it and has four columns: Figure, Value, Computed from, and Filter or query.
2. **Compute each ratio together with its parts.** A skill that calculates a control limit in code does not then divide by it mentally.
3. **Reconcile subtotals inside the block.** If 126 records matched, the exact and normalized rows add to 126, and each of those rows equals the sum of the classes it is made of. Fix a block that does not add up before writing anything from it.
4. **Handle rates by their own rule.** A rate read from an `MFG_*` variable or from the plant profile follows the plugin's `secret-config.md` file. The block names the source of the rate, and the value appears only where that file's audience rule allows.
5. **Write the prose by quoting the block.** Any number in the narrative, a table or a headline has a row in the block with the same value. A number without a row counts as a defect.
6. **Place the block according to the output.** When the skill already emits "the structured data behind the report," the block is part of that data. When the output is a controlled document going to a customer or supplier, the block stays on the internal side.